A batch of input documents has to end up as a single checked table in `/mnt/session/outputs/`. One way to divide that job is by skill: fast extraction into a JSON file per document (on Claude Haiku 5.5, for example), a comparison of each JSON file with its original, and a last step that applies corrections and saves the table. In Claude Managed Agents (beta), these become an extractor, a verifier and a lead in one multiagent session, with file paths written into every delegated task.